**`ZoomCCInterface` and iOS lifecycle callbacks**

`ZoomCCInterface` is where an iOS app using the Zoom Contact Center SDK should forward its app lifecycle callbacks. The Zoom plugin's Contact Center runbook, in Anthropic's knowledge-work-plugins repository, includes this under its cleanup checks and names two callbacks as examples, not as a complete list:

```
appDidBecomeActive
appWillTerminate
```

The instruction is specific to iOS.